**Matching your format and knowing what to check**

A rep who wants a Claude Cowork prep sheet in their own structure and voice can get it by placing an example they like in the working folder alongside the deal files. Review also gets a clear starting point when the shaky parts of the draft are marked. The line to include in the call prep prompt for that purpose is "flag anything you're not confident about."